A consultant needs one Terraform configuration to create agent resources under more than one set of login details, and he isn't sure how to lay that out. The Anthropic Terraform provider's repository, anthropics/terraform-provider-anthropic, shows the pattern in a Claude Managed Agents example named `multiple-identities`, at `examples/managed-agents/multiple-identities/`.

That example creates resources under three identities. The mechanism it uses is aliased provider blocks, that is, several provider blocks in one configuration distinguished by alias. Since the example is a complete configuration that can be copied and run, he can read it for the layout and then apply it.

As with the other Managed Agents examples apart from `bedrock`, the credential is an API key or profile for the target workspace. The run follows the usual order: change into the example's directory, export `TF_VAR_organization_id`, then run `terraform init` and `terraform apply`.